**Linked, but without the connection ID or tokens**

A timeout can swallow the code exchange response in Linked billing (beta, Claude API) after the customer's connection was made. The back end then lacks the connection ID and the OAuth tokens. Recovery depends on the scopes originally requested. A second approval with an unchanged scope gives back the same connection ID and a fresh access token when the scope was only `billing:attribution`. The customer has to be unlinked and link again when the request also included the refresh token scope, `offline_access`.